**Q: We run a coordinator setup in Claude Managed Agents. How can I see in Terraform which agents it's allowed to spin up, and are versions included?**

Read `multiagent.coordinator.agents` from the `anthropic_beta_agent` data source in the Anthropic Terraform provider. This read-only attribute list holds the agents that the coordinator may spawn as session threads, and each one is resolved to a specific version. Every entry has two nested attributes, `advisor` and `agent`. Under `agent` you find `id` (String) and `version` (Number), and under `advisor` you find `model`, the advisor model id. Remember that the parent `multiagent` attribute is null for a single-threaded agent.

```hcl
output "spawnable_agents" {
  value = data.anthropic_beta_agent.example.multiagent.coordinator.agents
}
```